# Code review: structured output on an auto-resuming client

The change below uses the Anthropic TypeScript SDK with the beta `betaAutoResumeMiddleware`, which resumes turns that stop early. `NumbersResponse` is a Standard Schema with a `primes` array.

```ts
import Anthropic, { betaAutoResumeMiddleware } from '@anthropic-ai/sdk';
import { betaStandardSchemaOutputFormat } from '@anthropic-ai/sdk/helpers/beta/standard-schema';

const client = new Anthropic({ middleware: [betaAutoResumeMiddleware({ maxResumes: 3 })] });

const message = await client.beta.messages.parse({
  model: 'claude-sonnet-5-6',
  max_tokens: 1024,
  messages: [{ role: 'user', content: 'What are the first 3 prime numbers?' }],
  output_config: { format: betaStandardSchemaOutputFormat(NumbersResponse) },
});

console.log(message.parsed_output!.primes);
```

**Last line.** Please drop the `!` and handle `null`. If the answer is still cut off when resuming stops, `parse()` returns a `parsed_output` of `null`, unless a complete text block came earlier. A stream's `finalMessage()` behaves the same way, so the planned streaming version needs the check too.

**Logging partial output.** When a turn cannot be resumed, for instance because `max_tokens` is too small, the cut-off block lands in `incomplete_content` and not in `content`. A log of `content` alone will miss it.

**Error handling.** This call has no `try`/`catch`. A failure in a request that resumes the turn is thrown from the call itself.

**On adding `betaRefusalFallbackMiddleware` next.** That will not work, because the two middlewares cannot be combined. Use the `fallbacks` request param where it is available, and note that fallbacks are not tried once a turn resumes.

**On a second client for other limits.** One client is enough. Pass another `betaAutoResumeMiddleware` instance in the `middleware` request option of the call that needs it; the last one wins. For a call that should never resume, pass `resumption: { type: 'disabled' }`.